**What is the Rhizome AI plugin for Claude?**

Rhizome AI is a plugin listed in the Claude Marketplace on claude.com, where its page offers an "Add to Claude" option. It is aimed at regulatory questions about health authorities, abbreviated HA in its listing. The listing's headline claim is that the plugin can "Answer any FDA, EMA, or other HA question with exact, page-level citations and exhaustive research." That description is the plugin listing's own, and it makes two promises: answers point to the specific page that supports them, and the research behind them is exhaustive. The FDA and EMA are named directly, while the words "or other HA" extend the claim to further authorities.